**`vault_ids` is a create-only setting**

Setting `vault_ids` attaches vaults, the credential stores of Claude Managed Agents (beta), to a session. The field is accepted when the session is created. It cannot be set through a session update: the SDK docstring describes that use as "Not yet supported; requests setting this field are rejected". Every vault a session will rely on therefore has to be included in the create request.